**Recreating a deleted memory from its history**

A memory deleted from a Claude Managed Agents memory store (beta) can be rebuilt as long as the wanted memory version, an immutable snapshot of a past mutation, is still retained. No restore endpoint exists for this. Retrieve the version, then send its `content` to create, `POST /v1/memory_stores/{memory_store_id}/memories`. Had the memory still been live, update (`POST /v1/memory_stores/{memory_store_id}/memories/{memory_id}`) would be the call to use. In Python, with `version_id` naming the snapshot:

```python
version = client.beta.memory_stores.memory_versions.retrieve(version_id, memory_store_id=store.id)
mem = client.beta.memory_stores.memories.create(
    store.id,
    path="/preferences/formatting.md",
    content=version.content,
)
```